# Comparison: Zoom Classic and Granular OAuth Scopes

A Zoom OAuth scope is a permission string that limits API access. The scopes architecture guide in the partner-built Zoom plugin, part of Anthropic's knowledge-work-plugins GitHub repository, describes two ways of writing one.

| | Classic | Granular |
|---|---|---|
| Pattern | `{resource}:{action}:{level}` | `{service}:{action}:{data_claim}:{access_level}` |
| Own data | no suffix: `meeting:read` | `user`: `meeting:read:meeting:user` |
| Account-wide | `:admin`: `meeting:write:admin` | `admin`: `meeting:write:meeting:admin` |
| Other level | `:master` for multi-account access: `user:master` | `account` for account settings: `account:read:settings:account` |

**Structure.** A Classic scope names a resource, an action and a level. Thus `meeting:read` reads the user's own meetings, `meeting:write:admin` creates or updates meetings for every account user, and `recording:read:master` reads recordings across all sub-accounts. A Granular scope starts with the service (the API category: meeting, user, recording) and the action (read, write, delete), then adds a data claim naming the specific data type (meeting, participant, invite_links), and ends with the access level (user, admin, account).

**Who approves a Classic scope.** Any user can authorize a scope that has no level. An `:admin` scope needs someone with an admin role, and a `:master` scope can be authorized only by the account owner.

**How they map.** The correspondence is not one to one, because a single Classic scope can equal several Granular ones:

- `meeting:read` corresponds to `meeting:read:meeting:user` together with `meeting:read:list_meetings:user`.
- `meeting:write:admin` corresponds to `meeting:write:meeting:admin`, `meeting:write:settings:admin` and more.